**`result` of `claude_directory_domain_checked`**

`result` states what a domain-control check found in the Compliance API's `claude_directory_domain_checked` activity (`GET /v1/compliance/activities`). It takes one of four values:

- `proven`: the DNS TXT record that proves control was found.
- `not_proven`: the domain's DNS gave a usable answer, and that record was not in it.
- `could_not_check`: the domain's DNS gave no usable answer, which says nothing about who controls the domain name.
- `unspecified`.